# Troubleshooting the End of a Claude API Latency Search

These entries cover a measured latency search, in which speed changes to a Claude API workload are compared on an eval against the baseline (the current setup). The search produces two results: the fastest eligible configuration costing no more per task than today, and the fastest eligible one inside the cost limit.

**Both results are the baseline.** This is a valid outcome. Report "no changes recommended".

**The target was met early, and it is unclear whether work remains.** Meeting the latency target is one of four endings. The others are a finished plan (all levers measured, sweep and combinations run), a budget or clock reduced to the held-back reserve, and an instruction to stop. For a met target, a finished plan or an exhausted budget, the closing stages still run, beginning with choosing the two results and ending with the final re-run.

**The search was stopped before every kept change had been removed once.** A change's share normally comes from removing it alone from the result. Without that removal, put the change's own measured ratio in the hand-over and label it clearly. Nothing further is billed to complete the report.

**The hand-over is hard to compare.** Place the two results, their ties and the baseline next to each other. Compare them on seconds at the chosen percentile, quality, cost per task, number of full passes and the second wait where there is one, and put the shares under each result.

**The new configuration is live, but the gain is unconfirmed.** Eval timings precede cutover. Once the chosen configuration is serving traffic, check the production timing logs at the same percentile that was chosen for the search.